During a week-long refactor, Ravindra is tired of prefixing every request in Claude Code with "use a workflow." He wants Claude to decide on its own when a task deserves many agents.

Ultracode is the setting for that. It switches on automatic orchestration of dynamic workflows, so Claude plans one for each substantive task without being asked, at whichever effort level his session already runs at. He types:

```text
/effort ultracode
```

That command holds only for the current session. To have every session open with it on, he sets the `ultracode` setting instead. When the refactor ends and he is back to small fixes, he turns it off:

```text
/effort ultracode off
```

While it is on, requests consume more tokens and take longer than they would without a workflow.